Every time a contracts attorney uses the team's standard reply to vendors, she rewrites the same awkward paragraph. Her colleagues may be doing the same, yet the master copy never changes.

Two stages of the seven-stage template lifecycle in the legal-response skill deal with this. The skill is part of the Legal Productivity Plugin in Anthropic's knowledge-work-plugins repository. Its feedback stage tracks when templates are modified during use, in order to identify improvement opportunities, and her repeated edit is that kind of modification. The update stage follows, revising templates when laws, policies or best practices change.

The skill says templates should be living documents. When a user modifies a templated response generated by `/legal-response`, it instructs Claude to suggest updates so the template can be improved over time. Feedback comes after the use stage, and update comes just before retirement, the last stage.